Sam is learning to build document question-answering with Claude on a small personal budget. Halfway through a tutorial notebook, the testing cells are still running after his coffee break, and he is worried about burning through tokens.

He is working through Anthropic's Claude Cookbook guide on Retrieval Augmented Generation (RAG), published July 2, 2024, which shows how to let Claude answer from a knowledge base. The wait is expected. The guide's evaluations are meant to mirror a production evaluation system, so they can take a while to run. Running them in full may also bring him up against rate limits, depending on his usage tier. For someone trying to conserve token usage, the guide's suggestion is to consider skipping the full end-to-end eval. The suite measures the retrieval pipeline independently of end-to-end performance.